Kenji is building an internal dashboard and plans to have it pull a list of Claude projects from the tagging API, then split each ID apart to guess which team owns it.

Both parts of that plan need to change. In Update Project Tags (`POST /v1/organizations/apps/projects/{claude_project_id}/tags`, Claude Admin API, beta for eligible Claude Enterprise organizations), the `claude_project_id` path parameter is the project's ID, and it should be handled as an opaque string: stored and passed along whole, without parsing it or reading meaning into its format. The project tags endpoints also don't list projects, so the dashboard must already have each ID from somewhere else before it calls them. For team ownership, Kenji can record the team as a tag value, for example `{"tags": {"team": "design"}}`, provided the organization has a tag key named `team`.